The SuperBooks connector never moves money, according to the SuperBooks listing in the Claude marketplace. Bank connections, payments and billing exist only in the SuperBooks app, so Claude does not reach them through the connector. Sending an invoice emails it to the customer, and the listing says nothing else leaves the user's account.